A technical writer who builds a docs site with Claude Code wants one kind of alert when Claude asks for approval and a different one when it has been sitting and waiting for her reply. She asks whether the two cases can be told apart.

They can, with Notification hooks. As the hooks-patterns reference of the claude-automation-recommender skill (claude-code-setup plugin) explains, these hooks run when Claude Code sends notifications, and matchers filter them by notification type.

The `permission_prompt` matcher fires when Claude requests permissions. The `idle_prompt` matcher fires when Claude is waiting for input, after 60+ seconds idle. In the `"Notification"` array of her hook configuration, she writes one entry with `"matcher": "permission_prompt"` and another with `"matcher": "idle_prompt"`, and gives each its own command. The configuration goes in `.claude/settings.json`.